"Content policy enforcement with Claude", a cookbook in Anthropic's claude-cookbooks repository, names three constraints on reviewing content against a written policy. First, decisions have to be consistent, meaning that two identical submissions can't get different answers. Second, rejections have to be explainable, because submitters appeal and regulators ask. Third, whatever enforces the policy has to change safely, since the policy itself keeps changing, for example with a new state regulation or a new category of scam.